**`client.files.retrieve_metadata(file_id)`**

`retrieve_metadata` is the Claude Python SDK method that fetches information about a single file stored with the Claude Files API. Its argument is the file's ID, such as the `id` value returned when the file was uploaded. Unlike `client.files.list()`, which returns a page of files, this call concerns exactly one.

```python
file = client.files.retrieve_metadata(file_id)
print(file)
```